**Q: Can the time that a session runs count toward its budget on a self-hosted Claude Managed Agents server, or only tokens?**

Running time can count. Set `pricing.session_runtime_per_hour` (environment variable `CMA_PRICING__SESSION_RUNTIME_PER_HOUR`) to the price, in US dollars, per hour that a session runs. The server uses this price, along with the token prices in `pricing.models`, to compute a session's cost for session budgets.

The default is `"0"`, so an hour of running time is priced at zero until you change it. In the settings file, the price goes in quotes. This example charges $2 per hour:

```yaml
pricing:
  session_runtime_per_hour: "2"
```

Restart your servers after the edit.